**`availableModels` and Mantle models**

`availableModels` is a setting in the Claude Code settings file. Listing a Mantle model ID in it makes that model appear in the `/model` picker; Mantle is the Amazon Bedrock endpoint that serves Claude through the native Anthropic API shape. Entries with the `anthropic.` prefix become custom picker options, and those matching the Mantle format are routed to Mantle. The setting also restricts the picker to the listed entries, so include the other models you want.

```json
{
  "availableModels": ["opus", "sonnet", "claude-haiku-4-5", "anthropic.claude-haiku-4-5"]
}
```